**Q: I already have a claude.ai connector hooked up. Can Claude Code subscribe to its MCP events?**

Not yet. claude.ai connectors aren't supported for MCP events, the public beta feature in Claude Code v2.1.345 or later that lets Claude start working when a server reports an event such as a finished build.

A subscription needs a server that meets three conditions. It uses the HTTP or stdio transport, it is on MCP protocol revision 2026-07-28, and you add it to Claude Code yourself, for example with `claude mcp add` or through an entry in `.mcp.json`. Choose a server you trust, because event text can contain prompt injection and Claude can act on it with your current permissions while you're away.